**A reviewer flagged `0.875rem` appearing twice in the Claude button CSS. For a double-size button, do we update both?**

Update only one. The value appears in the `font` shorthand and again on its own line:

```css
font: 500 0.875rem/1.4286 ui-sans-serif, system-ui, -apple-system, "Segoe UI",
  Roboto, "Helvetica Neue", Arial, sans-serif;
font-size: 0.875rem;
```

To resize, edit the separate `font-size` line and leave the size inside `font` alone; doubling means `font-size: 1.75rem`. Height, padding, corner radius, logo and gap then grow with the text. The exceptions are the 1-pixel border and the focus outline, which keep their sizes. This holds for the sign-in and Linked billing buttons of Claude Platform OAuth, a prerelease Beta Service that can change and might not be suitable for production use.